**Any Claude service partner that knows trading systems?**

28Stone Consulting fits that description. It appears on the Claude Marketplace service partners page with the Select tier label, and it was founded in 2011. According to its listing, 28Stone builds custom software for capital markets and financial services. The work spans electronic and hybrid trading platforms as well as modernizing and migrating legacy systems. Its clients, as the listing names them, are sell-side firms, buy-side firms, market venues and brokers.